cURL's `-o` option names the local file that receives a download. Paired with `GET /v1/files/$FILE_ID/content`, it saves the contents of a Claude Managed Agents (beta) session file to disk, here as `downloaded_file.txt`:

```bash
curl "https://api.anthropic.com/v1/files/$FILE_ID/content" \
  -H "x-api-key: $ANTHROPIC_API_KEY" \
  -H "anthropic-version: 2026-10-21" \
  -o downloaded_file.txt
```

`$FILE_ID` identifies the file to fetch. Two headers accompany the call, the API key and the API version, and no `anthropic-beta` header is sent.